# Four Mistaken Beliefs About Locking Down Tools on Amazon Bedrock

Each belief below concerns Claude Managed Agents (beta) on Amazon Bedrock. An MCP toolset there has a `default_config` (Java, PHP: `defaultConfig`; C#, Go: `DefaultConfig`) and per-tool entries in `configs` (C#, Go: `Configs`). Its tools come from an AgentCore Gateway.

**"The request succeeded, so my tool names are right."** A name in an MCP toolset's `configs` that matches no tool raises no error. The tool you had in mind follows `default_config`.

**"I read the agent back and saw the entry, so it's in effect."** A mismatched entry still appears in the readback. Seeing it there does not show that it applies to any tool.

**"A typo only costs convenience."** It can remove a safeguard. If the entry was supposed to disable a tool, that tool can remain enabled. If the entry was supposed to hold a call for approval and the toolset runs under `auto` or `always_allow`, the call can go through with nobody approving it.

**"Once the agent says `always_ask`, every call waits for a person."** The `always_ask` policy makes each call wait for approval, but an update that sets it misses several kinds of session:

- sessions that already exist
- new sessions that name an older version of the agent
- new sessions that override the agent's tools
- new sessions of a coordinator (a multiagent agent that lists other agents) that has not been updated to name the new version

Existing sessions are handled by replacement. Archive each session of the agent, and each session of any coordinator that lists it, then start a new one.